**Where do I give Claude blanket permission to launch subagents?**

*I'd like my Claude API agent to start multiagent workflows without checking with the user every time, but only while my orchestration mode is active. Where does that permission go?*

Write it into the description of the orchestration tool itself. The pattern calls this standing consent: the description says that, as long as the mode is on, the model should author and run a workflow for every substantive task with no need to ask first. Anthropic's example Workflow tool includes this sentence: "Standing consent: while a system message confirms orchestration mode is on, that opt-in is standing."

The consent is therefore conditional. A mid-conversation system message, available on supporting models and platforms, reports whether the mode is on, and once it is off the tool's opt-in rule returns.